**From draft plan to compliance file: the later steps in order**

The portfolio-rebalance-review skill in Anthropic's Claude for Financial Advisors plugin reviews a client's portfolio in numbered steps. The sequence below follows one household through the later ones.

**Step 4, rebalance prep.** Claude identifies the adjustments that would return the household to target and checks their feasibility. The review concerns this household alone. Trading one security across many households at once, known as block trading, falls outside the skill's single-household design, so Claude records it as a known limitation and doesn't try to aggregate.

**Step 5, the rationale memo.** Each rebalance gets a memo for the compliance file, because the memo is a books-and-records item. It follows `templates/rebalance-rationale-memo.md`, with headings and line labels unchanged. Required content is the client objective or investment policy statement (IPS) reference, what drifted and why, what is being changed and what each change addresses, and the tax impact considered. A household without tax-advantaged accounts is identified as such in the memo.

**Step 6, output.** The close of this step is where a performance comparison of the current and proposed portfolios is offered. Three conditions remove the offer: the Step 2b analytics didn't run, the advisor asked for analysis only, or Step 4 produced no changes worth comparing, as with a household in band across every sleeve.

**Step 4b, on request.** Despite its number, the comparison runs after the advisor accepts the Step 6 offer, and the same three conditions block it from running. The first has an exception: where the advisor has since agreed to the save that the analytics need, Step 2b runs first.